# How to set a default on each MCP elicitation field type

In the Model Context Protocol (MCP), an elicitation request asks the user for input and describes each field with a primitive schema. The proposal SEP-1034 (created 2025-07-22, Final) gave string, number and enum schemas a `default` field. The shapes below are those of the accepted proposal; check the current MCP specification and its changelog for later changes.

Two rules apply to every type. The `default` field is optional, which keeps full backward compatibility, and any value supplied must match the schema's type.

**For text, use StringSchema.** Set `type: "string"`. The fields `title`, `description`, `minLength`, `maxLength` and `format` are optional, and `format` takes "email", "uri", "date" or "date-time". The default is a string.

```typescript
{ type: "string", title: "CC", format: "email", default: "john@company.com" }
```

**For quantities, use NumberSchema.** Set `type` to "number" or "integer". Optional fields are `title`, `description`, `minimum` and `maximum`. The default is a number.

```typescript
{ type: "integer", title: "Copies", minimum: 1, maximum: 10, default: 2 }
```

**For a fixed set of choices, use EnumSchema.** It also has `type: "string"`, and it requires `enum`, an array of strings. The fields `title`, `description` and `enumNames` (another string array) are optional. The default is a string with one extra constraint: it has to be one of the values in `enum`.

```typescript
{ type: "string", title: "Priority", enum: ["low", "normal", "high"], default: "normal" }
```

Leave `default` out when the server has no sensible value to suggest, since a schema without it remains valid.